Suppose you run self-hosted Claude Managed Agents on Kubernetes and want the daily review of risky sessions to follow Berlin time. Environment variables aren't the route on Kubernetes or on Docker Compose, so you edit the settings. On Kubernetes, put the key beneath `config` in the `server` block you already have, turn each dot into a nested level, and apply the change:

```yaml
server:
  config:
    console:
      timezone: Europe/Berlin
```

That key is `console.timezone` (variable `CMA_CONSOLE__TIMEZONE`). The other two risk detection settings nest the same way: `risk_detection.serve` (`CMA_RISK_DETECTION__SERVE`) and `risk_detection.retention_age` (`CMA_RISK_DETECTION__RETENTION_AGE`).